`/tui fullscreen`, run at the Claude Code prompt, turns on the fullscreen rendering that iTerm2 needs before a mod's `Image` element (a PNG or raw pixels) draws as a picture:

```
/tui fullscreen
```

The variable `CLAUDE_CODE_ALT_SCREEN_FULL_REPAINT` must be left unset, because the picture doesn't draw in iTerm2 while it is set to `1`. Otherwise the user sees the dimmed `alt` text. Drawing in iTerm2 also needs iTerm2 3.5 or later and Claude Code v2.1.305 or later.